Compaction blocks are part of `message.content` when the tool runner of the `anthropic` Python SDK uses server-side compaction, which is the `compact_20260112` edit under the beta `compact-2026-01-12`. They matter to any loop around `client.beta.messages.tool_runner()` that rebuilds the `messages` list on its own. Such a loop must append the whole of `message.content`, with the compaction blocks left in, and not a filtered subset of it.